A hospital data quality lead suspects that any tool that speeds up pulling information from medical records will also make more mistakes. He wants an example that reports both speed and correctness. Anthropic's case study summary for Carta Healthcare gives both figures: Carta Healthcare uses Claude to reduce clinical data processing time by 66% while achieving 99% accuracy. The two numbers describe Carta Healthcare's results as Anthropic summarizes them. Andrew Crowder, VP of Engineering at Carta Healthcare, adds on Anthropic's Claude healthcare solutions page that implementing Anthropic models via Amazon Bedrock "has allowed for rapid and secure deployment of the newest models" for the company's hybrid intelligence AI system for clinical data abstraction.